**Can an old, never-scanned plugin version still be served?**

Yes. A Claude Enterprise plugin version stored before your organization enabled scanning has no result, and that absence neither withholds the plugin from members nor blocks a Plugins API request to make it the served version. The API reports it as `content_scan: null`. The feature involved is content scanning, switched on as an organization setting in claude.ai. Organizations on zero data retention or customer-managed encryption keys are not offered it.